A teaching assistant is handing a lab computer back at the end of term. He still has a Claude Code session running in the background and wants to sign out from there. He remembers trying this months ago and seeing nothing happen.

His memory is right: `/logout` in a background session used to have no effect. Claude Code 2.1.323 changed that, and the command now does in a background session what it does in a terminal.

```
/logout
```

It signs out every session on the computer, deletes stored MCP logins and plugin secrets, and ends the session. The reach is wider than the one session where he types it. Any other Claude Code session on that machine is signed out as well, and the saved logins for MCP servers and the secrets kept for plugins are gone afterward.